A retired teacher on Claude Free likes to rate answers while planning his garden, pressing thumbs up on good ones and thumbs down on bad ones. He had also agreed to let Anthropic use his chats to improve Claude, and he asked himself how long any of this is kept.

The answer is 5 years for both. The Privacy Policy changes that Anthropic announced for September 28, 2025, with the effective date later moved to October 8, 2025, set a 5-year retention period for data that a user chooses to let Anthropic use to improve Claude. A retention period is the length of time the data is kept. The same 5-year period also applies to feedback shared with Anthropic, for example through the thumbs up/down button that he uses.